Amara is a novelist with sore wrists who prefers speaking to typing. On her Debian computer she wants to talk to Claude out loud, and she would also like to speak text into her email program and manuscript editor. She has a Pro plan.

Claude Desktop on Linux (beta) covers most of this. Dictation in chats works, so Amara can speak her messages to Claude. The "Dictate a new chat message" shortcut isn't available on Linux, so she can't begin that way.

For her other programs, the fitting feature is quick write, which is in beta. On Free, Pro, Max, and Ultra plans, quick write lets a user dictate in almost any app on X11. Amara's Pro plan qualifies, so the remaining condition is that her desktop session runs on X11.